The owner of a small bakery orders flour and butter from a wholesale site, and her nephew is building a browsing agent to do it. He knows what the button he wants looks like and what it does, but he has no idea how the page's markup labels it.

For that case the Claude API's beta browser toolset has the `find` action, whose input type is `BetaBrowserFindInput`. It locates elements that match a natural-language description, such as "search bar" or "add to cart button". The result is up to 20 matches, and they come with element references, which are identifiers like "ref_7" that later actions can use as a target.

```json
{ "query": "add to cart button" }
```

On a catalog page with dozens of such buttons, a single `find` call returns no more than 20 of them.